**I've got a whole month of bills and crypto transactions to pair up, and a few vendors still need paying. I assume the TRES invoice matching skill won't do either in one go?**

Your assumption holds on both counts. The `tres-invoice-bill-matching` skill in the TRES Finance plugin for Claude Code does not yet support bulk, many-to-many matching. It also treats sending payments, through `sendBillPayment` or `sendInvoicePayment`, as a separate workflow. Both are on the skill's out-of-scope list, and it tells Claude to redirect politely if asked for them. For a backlog, the skill does offer a loop: after each successful match it asks whether to match another transaction or invoice/bill and restarts without checking the ERP connection again.